Every night, a greenhouse management app emails its developer a digest of what its irrigation-planning agent did. The line meant to quote the second model's guidance contains only `[{"type": "redacted"}]`, and the developer suspects that the guidance was lost.

Nothing was lost. The agent runs on Claude Managed Agents (beta) and uses an advisor, a model that the session's primary thread consults mid-turn. Its configuration names Claude Opus 5.6, the default advisor choice:

```python
"advisor": {"type": "enabled", "model": "claude-opus-5-6"}
```

Claude Opus 5.6 is a redacted advisor. The agent reads the full advice server-side, while the client sees only `[{"type": "redacted"}]` as the message content. The digest can report that a consultation took place, but it cannot quote the advice. Readable advice needs a plaintext advisor such as `claude-opus-4-8`, which is valid only when the agent's own model is `claude-opus-4-8` or below.